**`availableModelsMatch` set to `exact` in Claude Code**

`availableModelsMatch` is a Claude Code managed setting that affects how entries in `availableModels`, the list of allowed models, are matched. When its value is `exact`, each entry allows only the version that it names. New model releases therefore stay blocked until an admin lists them. Anthropic suggests this configuration for teams that approve each model before it is used.